**Reply to a developer: three questions about `thinking` in a Claude Sonnet 5 order assistant**

Thanks for the details. Your Claude API requests use `claude-sonnet-5` with `thread`, the advisor tool and `output_config.format`, and all three interact with `thinking`, the field that sets whether Claude reasons in thinking blocks.

**You asked whether simple follow-up questions can turn thinking off.** Claude Sonnet 5 accepts `{"type": "disabled"}` in general, but a message thread holds its `thinking` configuration fixed. The two parts that may vary inside the thread are `display` and `block_binding`. Choose the type when the thread starts. If the aim is only to look at or hide the reasoning text, changing `display` is allowed:

```json
{"thinking": {"type": "adaptive", "display": "summarized"}}
```

`block_binding` belongs to preserved thinking and requires the `thinking-binding-controls-2026-08-01` beta.

**You asked whether the setting also configures the advisor.** It doesn't. When `tools` contains the advisor tool, the request's `thinking` reaches the executor and no further.

**You asked whether JSON output leaves room for reasoning.** It does. `output_config.format` works alongside thinking. The text block carries nothing except the JSON, so any working-out happens in thinking. That is worth weighing before you fix the thread's type at `"disabled"`.

One related point, since your threads grow long: if you add thinking block clearing under `context_management`, thinking must be on. With thinking off, that setting returns a 400 error.